# Decision & Notification in the Prior Authorization Review Skill

Anthropic's GitHub repository anthropics/healthcare contains the Prior Authorization Review Skill, a Claude Code skill for health insurance payer organizations: Medicare Advantage plans, Commercial payers and Medicaid MCOs. It takes prior authorization (PA) requests sent by healthcare providers and validates their medical necessity against coverage policies. What it generates are draft recommendations only. Appropriate professionals must review them, and the payer organization remains fully responsible for every final authorization decision.

Subskill 2, named "Decision & Notification," turns an assessment into the final decision and its documentation. An approval receives an authorization number, a denial receives a rationale, and a pended request (one held for more information) receives specific documentation requests. The subskill also produces a provider notification letter, a complete audit trail and a final decision package.

Its required input is `waypoints/assessment.json`, the consolidated assessment from Subskill 1. No tools are needed, because the work is document generation only. Claude is told to check that the file exists, has a recommendation field and has clinical data. If a check fails, it is to display "Assessment not found - Please complete Subskill 1 first." and exit.

The work proceeds in five steps:

1. Load the assessment.
2. Confirm or override the recommendation.
3. Generate decision-specific content.
4. Create the decision waypoint file.
5. Display a final summary.

Two files result: `waypoints/decision.json` and the provider letter, `outputs/notification_letter.txt` or `.pdf`. The closing summary reports turnaround time, review type and confidence level, and the user can then view the decision letter, start a new PA review, or exit.